**Confirming that a sampling result is text in a Python MCP tool**

A summarizing tool on a Python Model Context Protocol (MCP) server wants text back after asking the client to call Claude, a request known as sampling. An example tool confirms what it received before returning anything, and it fails with `ValueError("Sampling failed")` if the content is not text. With `result` holding the awaited value of `ctx.session.create_message`, the check compares `result.content.type` against `"text"`:

```python
if result.content.type == "text":
    return result.content.text
else:
    raise ValueError("Sampling failed")
```